**Keeping tool results small in a Claude agent**

Whatever a custom tool returns lands in Claude's context window as input tokens. An insurance agent built on the Claude API that needs the policy for one claim gains little from receiving every policy on file. Offering `get_policy(claim_id)` rather than `get_all_policies()` avoids that waste. Where a tool can return many results, arguments like `limit`, `fields` and `date_range` give the model control over how much comes back. These two design choices are known as narrow accessors and scoping parameters.